**I just inherited a pipeline that reads Claude Enterprise cost and usage reports. What changed in December 2026 that I should know about?**

Two things changed on December 22, 2026, in the Usage and Cost Analytics API and the Claude Enterprise Analytics API.

First, three fields became nullable: `model`, `product` and `context_window` could now be `null`. This applied to data from November 1, 2026 (UTC), so it reached back before the announcement date. Update the pipeline so that it accepts `null` in all three.

Second, the timing of some costs moved. They began showing up during the month instead of after the month closes. Those costs are not new charges, only amounts that appear earlier in the reports.